**I've got months of work sitting in the Claude Science desktop app and a pile of questions about switching. Where am I supposed to start? I'm on my company's Enterprise plan, if that matters.**

Start at claude.ai/move-claude-science. That page serves both of your needs: it's where people who used the old Claude Science desktop app add their app work to Claude, and it's also where you get answers about moving.

Your plan does matter. On Team and Enterprise plans, an admin may need to allow adding app work first, so check with your admin if you can't proceed. For Enterprise, access to the standalone Claude Science app ended on January 8, 2027, and Claude Science is now turned on inside Claude.